**Is the Claude Tag API generally available yet, and which header does it use?**

It isn't generally available. The Claude Tag API is in beta, and its beta header is `experimental-claude-tag-2026-10-21`. Access is limited to Claude Enterprise organizations, so confirm that your organization is on Claude Enterprise before you build anything on it. Both conditions cover tasks such as managing the domain entries of a Claude Tag Bundle, which are the entries that allow or block Claude's network requests to named hosts. In the Python SDK, those calls sit under the beta namespace, at `client.beta.organization.claude_tag.bundles.domains`.